When an agent built on Claude Managed Agents (beta) calls a tool such as an internal inventory lookup that you implemented, the execution is your job. The agent announces the call and then holds until your program answers it. Tools that work this way are called custom tools. The announcement arrives as an `agent.custom_tool_use` event, and the answer you post has to be a matching `user.custom_tool_result` event before the agent moves on.